Before pointing a schema validator at events built from Anthropic Compliance API Security posture activities, confirm which Open Cybersecurity Schema Framework (OCSF) release it uses. Anthropic's mapping targets OCSF 1.6.0. With a different release, go through the mapped attributes and compare them with that release's definitions, since some differ: 1.7.0 gives `metadata.uid` another meaning, for example. The targeted release is written on every mapped event as `1.6.0`, in `metadata.version`.